A developer builds a troubleshooting agent for industrial printers on a self-hosted Claude Managed Agents server. Technicians paste error messages into a session, and the developer plans to let the agent look those messages up online. She assumes that because the server is hers, the pasted text stays there.

With the `web_search` and `web_fetch` tools turned on, that assumption doesn't hold. Search queries and fetched URLs can carry text from a session to two outside places: the search service that the inference provider uses, and the sites that the agent reads. A pasted error message could travel out as part of a query or a URL. She should weigh this before setting `web_tools.enabled: true`. If queries and URLs must stay under her control, her own MCP server is the way to provide web access instead.